Most conversions in a Go spreadsheet-helper bot still succeed after its Claude SDK upgrade, but a few now fail. The bot passes messages through the `mcp.ToMessage` helper, and the failing ones all carry a role that is neither the person's nor Claude's.

This is intended behavior in v2 of the Go SDK, the version adopted when moving to API version `2026-10-21`. `mcp.ToMessage` accepts the roles `user` and `assistant`. For any other role it returns an `*mcp.UnsupportedValueError`. In v1 the helper copied whatever role it was given into the resulting message, which is why the same inputs converted before.

The bot has two places to deal with it: check that the role is `user` or `assistant` before calling `mcp.ToMessage`, or handle the `*mcp.UnsupportedValueError` afterward, for example by skipping that message.